**`/tasks` and the agent map**

`/tasks` is a command you type in the prompt box of the Claude Code VS Code extension:

```text
/tasks
```

It opens the agent map, a list of the session's subagents and background tasks. A dev server is one example of a background task that appears there. Each row opens a card when clicked, and from that card you can read the activity of the subagent or task, or stop it.